The vendor-ai-review skill, in the ai-governance-legal plugin of anthropics/claude-for-legal, treats an acceptable use policy as insufficient by itself. In its account, such a policy says only what the customer can't do with the vendor's AI. It leaves open whether the vendor can train on the customer's data, what its liability is for AI errors, and whether it gives notice of model changes. So the skill tells Claude to request the service agreement or AI addendum when only that policy is shared, and to request the actual contract language when no terms have been shared.